**Sending the first user message while creating a Managed Agents session**

A caller can deliver the opening user message in the same request that creates a Claude Managed Agents (beta) session. The message is written as an event whose `content` is an array of blocks:

```json
{"type": "user.message", "content": [{"type": "text", "text": "Where is my order #1234?"}]}
```

That event goes into the `initial_events` array of the `POST /v1/sessions` body. Beside it, the documented example sets `agent` to `agent_011CZkYpogX7uDKUyvBTophP`, `environment_id` to `env_011CZkZ9X2dpNyB7HsEFoRfW`, and `title` to `Order #1234 inquiry`.